**One big trim or many small ones?**

One big trim, done rarely, is the better pattern for Claude API conversations on models with preserved thinking. The thinking in the turns you retain goes invalid with each new cut, so frequent small trims pay that cost over and over. This applies whenever the application does the shortening itself, whether it substitutes its own summary or simply deletes older turns. After such a trim, the retained turns' thinking has to be handled: either remove it yourself or send `"drop_block"`.